After a busy stretch of work, a data engineer notices she has used far more of Claude Code than she expected. Her setup includes several skills, some subagents and a few MCP connections to outside tools, and she wants to know which of them accounts for the most.

Claude Code has a command for this question:

```
/usage
```

The `/usage` command breaks down recent usage by skills, subagents, and MCPs. She can therefore see those three categories separately and avoid guessing from a single total. Delba de Oliveira and Michael Segner list it under reviewing usage in their June 30, 2026 article "Loop engineering: Getting started with loops," as one way to manage the tokens spent by loops, which are agents repeating cycles of work until a stop condition is met.